The Clerk plugin for Claude provides examples written for specific frameworks, according to its Claude marketplace listing. Next.js, React and Expo are the three frameworks named, and the listing follows them with "and more", so the named set is not the full set. Developers obtain these framework-specific examples through natural language prompts.